**A batch script that creates sessions too quickly**

A script that starts many sessions in a tight loop can send more requests than Claude Managed Agents (beta) allows. When that happens, calls come back with status 429. Rather than guessing how long to pause, the script should read the rate limit headers and time its next attempt from them. The error type that identifies this too-many-requests condition is `rate_limit_error`.